**As I understand it, the upsell skill in the Humantic AI plugin for Claude goes straight to recommending more products for a customer. Is that how it works?**

No, a check comes first. The skill is `expansion-play`, and the Humantic AI plugin's listing says it finds expansion opportunities after checking that the customer's current deployment is demonstrably working. Following that check, it finds what else the existing customer should be buying, who to raise it with, and when. It is intended for a seller or an account manager who is working on an upsell, and it is one of seven sales skills in the plugin from Humantic AI, Inc.